# Four identifiers in `anthropic_beta_claude_tag_bundle_targets`, compared

The `anthropic_beta_claude_tag_bundle_targets` data source in the Anthropic Terraform provider, which is in public beta, works with four identifiers. All four are Strings, and each has its own prefix, so the prefix shows what kind of object a value names.

| Attribute | Prefix | What it identifies | Role |
|---|---|---|---|
| `bundle_id` | `capp_` | The Bundle | Required argument |
| `id` | `btgt_` | The Bundle Target | Read-only, in each item |
| `slack_channel_id` | `slch_` | The Slack channel the Bundle is attached to | Read-only, in each item |
| `slack_workspace_id` | `slws_` | The Slack workspace the Bundle is attached to | Read-only, in each item |

Only `bundle_id` is supplied by the configuration, and it is the one argument that the data source requires. The other three come back inside the `items` list.

A Bundle Target is the record that a Bundle is attached to a particular Slack channel or workspace, and its `btgt_` identifier is opaque. Two different Bundle Targets never share one. It is also stable: pairing the same Bundle with the same target always yields the same `id`, including after the Bundle is detached and attached again.

The `slch_` value is easy to misread. It is the `id` of the channel object, and it is not the `channel_id` that Slack itself uses. The `slws_` value names the Slack workspace.